A technical writer named Olu keeps a documentation site in git. He likes to let a batch of changes accumulate and then read them all together as one diff, because a single paragraph shown in isolation tells him little. Approving each edit the moment Claude proposes it breaks that habit.

Claude Code's `acceptEdits` permission mode fits this way of working. It is meant for people who want to review changes after the fact, either in their editor or with `git diff`, instead of approving every edit inline. On his computer, Claude edits the files in his working directory without prompting, and Olu inspects the result afterward:

```bash
claude --permission-mode acceptEdits
# after Claude finishes
git diff
```

The review still happens, but it takes place once the edits are on disk.